**We're adding a "send the agent a hint" box to our app while it works toward a rubric. When should that box be disabled?**

Steering is allowed in Claude Managed Agents (beta): while an outcome is in progress, your client may send `user.message` events to nudge the agent's direction, though it never has to.

Two session states refuse the hint. When the session is waiting on you (`stop_reason: requires_action`) or is paused at its session budget (`budget_reached`), it accepts only settle events, and a steering `user.message` gets a 400. Disable the box in those states.

One exception applies to the first state: if the session uses async tools, the steering `user.message` is usually accepted at `requires_action`. "Usually" is not "always", so keep handling the 400.